A value of `0` for `git.max_session_transfer_bytes` removes the per-session Git traffic limit on a self-hosted Claude Managed Agents server. Any other value must be `1048576` or more, and the default is `8589934592` (8 GiB). The limit counts the bytes that one server carries for one session, adding uploads and downloads together. Once the total reaches it, the server answers the session's next Git requests with a `403`. The count goes back to zero each time a sandbox picks up the session. The environment variable is `CMA_GIT__MAX_SESSION_TRANSFER_BYTES`.